**Who validates input when Claude controls a desktop?**

Input validation belongs to you when you build on the Claude SDK computer toolset (beta, Python and TypeScript). Don't count on the SDK to catch a bad field before it reaches your driver, the class that works the mouse, keyboard and display. Check what each tool uses, and reject anything unusable with an explanation that a model like `claude-opus-5-6` can read and act on by sending a fixed call. The exception that carries this explanation is `ToolError`.

```typescript
import { ToolError } from "@anthropic-ai/sdk/helpers/beta/toolsets";

function checkPoint([x, y]: number[]): void {
  if (x < 0 || x >= 1280 || y < 0 || y >= 720) {
    throw new ToolError(`[${x}, ${y}] is outside the 1280x720 screenshot`);
  }
}
```